**A 404 for a workspace in a connected Enterprise Grid (Claude Tag)**

An HTTP 404 for a Slack workspace can appear even though the organization has already connected the Slack Enterprise Grid that the workspace belongs to. In Claude Tag this response is expected while that individual workspace has not been set up, and it lasts until setup happens. The endpoint that behaves this way is List Slack Workspaces, `GET /v1/organizations/claude_tag/slack_workspaces`, in the beta Claude API.